**My Claude Code SessionStart hook logs the model name. It works at launch, then crashes after `/clear`. Isn't `model` always in the input?**

It isn't. The `model` field carries the active model identifier, for example `"claude-opus-5"`, but it is optional in `SessionStart` input. Claude Code can leave it out, and running `/clear` is one of the known cases. Another is a session restored through conversation recovery.

Those are examples and not a complete list, so don't special-case them. Make the hook check whether `model` exists in the JSON before it reads the value, and decide what to do when it is missing, such as skipping that log line.